**MYOB in the report-builder skill**

MYOB is a read-only ledger in the report-builder skill of Anthropic's Small Business plugin, with the same profit and loss (P&L) and receivables shape as QuickBooks. Its P&L supplies revenue, expenses and net profit, with a monthly or quarterly breakdown and a prior-year comparison. Accounts receivable (AR) aging by customer comes from outstanding customer balances, which include at-risk flags. Accounts payable (AP) comes from outstanding payables, sales totals from sales invoice totals, and payment terms from the standard payment terms.